`allowedWorkspaceFolders` is the managed configuration setting in Claude Desktop on third-party (3P) that restricts which paths users may attach as workspace folders. Users can attach only folders inside a listed root, so a list made up of local folders keeps Windows users from attaching any network folder. A leading `~` expands to the user's home directory. Where that directory is on the local disk, this value lists one local root:

```json
["~/Claude"]
```